About $105 per month was the estimated cost of running the Claude Code Agent demo on AWS with its default settings. From smallest to largest, the items were Secrets Manager at ~$0.40, Backup at ~$2, CloudWatch Logs at ~$3, 50 GB of EFS at ~$15 and ECS Fargate at ~$85. The figures assumed 2 vCPU and 8 GB of memory. They are the estimate given for the default configuration in the infrastructure README of the archived repository anthropics/riv2025-long-horizon-coding-agent-demo.